# Design note: network settings and web tools for a build-report agent

**Context.** A team plans to use Claude Managed Agents (beta `managed-agents-2026-04-01`, called with cURL) for a job that posts build results to `api.example.com`. Two settings were discussed: the environment's `networking` object and the agent's web tools.

**Environment.** An environment is created with `POST /v1/environments`, and the body holds a `name` and a `config`. The team started from this baseline, a cloud environment with limited networking:

```json
{
  "name": "my-dev-env",
  "config": {
    "type": "cloud",
    "networking": { "type": "limited", "allow_package_managers": true, "allow_mcp_servers": true }
  }
}
```

**Decision 1: name the host.** To let a limited-network cloud environment reach a particular host, the team adds an `allowed_hosts` array inside `networking`, next to the two existing flags:

```json
"networking": {
  "type": "limited",
  "allow_package_managers": true,
  "allow_mcp_servers": true,
  "allowed_hosts": ["api.example.com"]
}
```

**Decision 2: leave both web tools off.** The `agent_toolset_20260401` toolset includes `web_fetch` and `web_search`, each switched by its own entry in `configs` on the agent:

```json
"configs": [
  { "name": "web_fetch", "enabled": false },
  { "name": "web_search", "enabled": false }
]
```

One engineer proposed enabling them in case the agent is later handed broader tasks. The team declined. These tools should be set to `"enabled": true` only when the job as described needs the web, and general-purpose or open-ended jobs keep them off. Nothing in the build-report description asks the agent to search or read web pages.

**Follow-up.** The handover notes tell the job's owner how to switch a web tool on: change `enabled` to `true` in the entry for `web_fetch` or `web_search`.